Reg Monitor, a Claude Managed Agent template in Anthropic's claude-for-legal repository, has a weekly default cadence for checking regulatory feeds. The README notes that active regulatory environments may warrant daily runs, naming financial services rulemaking cycles and cross-border AI regulation as examples. The cookbook does not schedule itself, so whichever cadence a team chooses lives in that team's own workflow engine.